# Grading RAG Answers with a Claude Judge

Retrieval augmented generation (RAG) lets Claude answer domain-specific questions by drawing on an organization's own documents. The Claude Cookbook guide "Retrieval augmented generation" (published July 2, 2024) measures such a system in two independent ways: the quality of the retrieval pipeline, and end-to-end performance, which asks whether the final answer is right.

For the end-to-end measurement, a second Claude model acts as a judge. It compares the Generated Answer, written by the RAG pipeline, with a reference called the Correct Answer. The recorded run used Claude 3 Haiku to generate and Claude 3.5 Sonnet to judge. Each verdict arrives as XML in this form:

```xml
<content>
<explanation>...</explanation>
<is_correct>true</is_correct>
</content>
```

Claude 3.5 Sonnet graded meaning rather than phrasing. An answer passed when it kept the critical information and contradicted nothing in the reference. Different wording, extra detail and missing supplementary points did not cause a failure. One question illustrates this. The reference said that both Claude 3.5 Sonnet and the Artifacts feature became available on June 20, 2024. The generated sentence dropped the word "both" and was structured differently, and the judge still returned `true` because the information was identical.

The evaluation covered 100 questions at roughly 4 to 6 seconds apiece and reported a running score at checkpoints:

```
Processed 90/100 questions. Current Accuracy: 0.8000
```

A complete run takes a while and may reach rate limits, depending on the account's usage tier. Anyone trying to conserve tokens should consider skipping the full end-to-end pass. Re-running on current models should be expected to give different absolute scores than the recorded run.